**Q: Can someone show me working Python that turns a text chunk into numbers on Vertex AI? It's for semantic search in front of Claude.**

Call `client.models.embed_content` in the Google GenAI SDK with the `text-embedding-005` model. This is the function from the Claude Academy course on Claude with Google Cloud's Vertex AI:

```python
from google import genai

client = genai.Client(
    project="YOUR_PROJECT_ID",
    location="global",
    vertexai=True
)

def generate_embedding(text):
    response = client.models.embed_content(
        model="text-embedding-005",
        contents=text
    )

    if not response.embeddings:
        return []

    return [e.values for e in response.embeddings]
```

Your chunk goes in through `contents`. When `response.embeddings` is empty, `generate_embedding` returns `[]`. Otherwise it collects `e.values` from each entry, giving you the embedding: floating-point numbers that represent the semantic meaning of the text.